Release manager Oskar has two questions before he hands a codebase to an agent: how to control which revision it works on, and where the files will land. In Claude Managed Agents (beta `managed-agents-2026-04-01`), two fields on the `github_repository` session resource answer them. `checkout` pins a branch or a commit, and `mount_path` overrides the default mount location, which is `/workspace/<repo-name>`.

This Python SDK resource entry, with a GitHub token in `GH_TOKEN`, pins the `main` branch and keeps the default location:

```python
{
    "type": "github_repository",
    "url": "https://github.com/anthropics/claude-cookbooks",
    "authorization_token": GH_TOKEN,
    "checkout": {"type": "branch", "name": "main"},
    # mount_path defaults to /workspace/claude-cookbooks
}
```

Oskar adds `mount_path` only if he wants the clone somewhere else. The clone happens on Anthropic-hosted `anthropic_cloud` environments; self-hosted sandboxes don't clone GitHub repositories.